**Q: I moved a working Claude Haiku 4.5 integration to Claude Haiku 5.5 and now the Claude API returns a 400. I changed nothing except the model. What's wrong?**

Check the request for three things that Claude Haiku 5.5 rejects, each with a 400 error:

1. `budget_tokens`, the setting Haiku 4.5 uses for manual extended thinking. Haiku 5.5 supports adaptive thinking only.
2. Assistant prefill, where you write the start of the assistant's reply yourself.
3. Sampling parameters set to non-default values.

The third item is stricter on API version `2026-10-21`. Under that version, Haiku 5.5 rejects a sampling parameter whatever its value, so resetting it to the default won't help. Remove the sampling parameters from the request, along with `budget_tokens` and any prefill.